**A rising bill and a slow answer**

Lena runs engineering for an online tutoring app built on the Claude API. Finance is asking why spending climbed, and students say they wait too long for replies. Her team has been guessing at both causes.

Claude Code's bundled `/claude-api` skill has one subcommand for each complaint.

For spending, she types `/claude-api cost-optimize` at the Claude Code prompt, in v2.1.247 or later. It profiles where the project's Claude API spend goes and proposes savings one change at a time. The options include prompt caching, trimming unneeded input and output tokens, batch processing, effort and model choice.

For waiting, she types `/claude-api latency-optimize`, which needs v2.1.319 or later. It finds where the time goes in existing Claude API code and proposes changes that reduce how long people wait.